**The `SpendLimit` object in the Claude platform's organization API**

A spend limit in the Claude platform's organization API is a configured cap on metered spend for one scope and one period. The API represents it as a `SpendLimit` object, whose `type` is always `spend_limit` and whose `id` is a unique tagged ID of the form `spl_...`.

Four fields define the cap: `scope`, `period`, `amount` and `currency`.

The `scope` field says what the limit applies to. It is a tagged union on `type`, and each variant carries the identifier for its own scope. The variants include `SpendLimitUserScope`, `SpendLimitSeatTierScope` and `SpendLimitRBACGroupScope`.

The `period` field, of type `SpendLimitPeriod`, is the length of the window over which the limit resets. It takes one of three values: `"daily"`, `"weekly"` or `"monthly"`. The cap applies to spend within each period.

The size of the cap is in `amount`, a non-negative integer written as a decimal string in the minor unit of the limit's currency. For USD that unit is cents, so "50000" is $500.00. When `amount` is `null`, no numeric cap is configured at that scope, and the effective report is the place to see whether a limit applies.

The unit for `amount` comes from `currency`, which holds the ISO 4217 code of the organization's billing currency.

Two timestamps record the object's history. Both are RFC 3339 datetimes: `created_at` gives the moment the spend limit was created, and `updated_at` gives the moment it was last modified.